Predicate devices and similar trials are what Claude looks for in OpenFDA and ClinicalTrials.gov when it prepares a protocol draft with the sample skill built for that job. Checking those two resources is part of the workflow of the Clinical Trial Protocol Draft Generation demo skill, which regulatory affairs professionals use to get a first phase 2 or phase 3 protocol for an investigational drug or a new medical device.